The roi-attribution skill in the partner-built Common Room plugin (in Anthropic's knowledge-work-plugins repository) gives Claude two ways to count CRM opportunity outcomes, depending on bucket size. A bucket of 100 or fewer opportunities takes a single call with `limit` 100, after which Claude counts and sums the results itself:

```
properties: [stage, amount, created, close, "recordCount"]
```

Larger buckets are split by month × stage group × type. Each one is counted with `recordCount` and `limit` 1, and dollar amounts are gathered by paging only the amount field.